**We want only one department using Claude with Microsoft 365 for now. How do we keep the rest of the company from connecting?**

A Microsoft Entra administrator can restrict Claude's Microsoft 365 connector once your tenant, meaning your organization in Microsoft Entra, has approved it. In the Microsoft Entra admin center, open **Enterprise applications** and select **M365 MCP Server for Claude**, removing the application type filter if the app isn't listed. Under **Users and groups**, add the department's people or groups. Next, open **Properties** and set **Assignment required?** to **Yes**. The connector has a second app, **M365 MCP Client for Claude**, so repeat both steps there with the same people and groups.